**Explaining the case behind a request for Anthropic records**

Beyond saying who is asking, an agent who emails Anthropic for records should explain what the request concerns. That means describing the inquiry and also stating the kind of matter involved. Anthropic calls these two items the description of the legal inquiry and the matter type of the legal inquiry, and both belong in a law enforcement request from an agent authorized to gather evidence for an official investigation.